`client.Beta.Messages.Batches` replaces `client.Messages.Batches` in the Claude Go SDK whenever a Message Batch, an asynchronous set of Messages API requests, relies on a beta feature. The change reaches beyond the service path: each batch type is swapped for its `Beta` twin. `MessageBatchNewParams` becomes `BetaMessageBatchNewParams`, and `MessageBatchGetParams` becomes `BetaMessageBatchGetParams`, as in this status check:

```go
batch, err = client.Beta.Messages.Batches.Get(ctx, batch.ID, anthropic.BetaMessageBatchGetParams{})
```